A game studio has Claude generate an internal wiki from its design notes, and a second Claude step answers questions from that wiki. An engineer changes the wiki-building instructions to make things cheaper, rebuilds, and sees a better score. A colleague points out that two builds from identical instructions never come out the same.

The colleague has found a real gap. When the artifact being tuned in a Claude cost-reduction search is itself a stochastic generation, such as a built index or wiki instead of a fixed prompt, the build step has its own variance.

The remedy is a no-change rebuild control. The engineer rebuilds the wiki with nothing altered, evaluates that rebuild, and compares it with the earlier build to measure build variance. This measurement comes before judging any edit, since an edit's apparent effect may be only the difference between two builds.